Does a Claude Code hook script have a shebang, use `set -euo pipefail`, read its input from stdin and validate that input? Are its variables quoted to prevent injection, are errors handled properly and sent to stderr, and how does it use exit codes? Does it contain hardcoded paths or long-running code? These ten points are what gets checked by `hook-linter.sh`, the linter in the hook-development skill of the plugin-dev toolkit in anthropics/claude-plugins-official.